**Q: I can't know my Cloud Run URL before anything is deployed. Am I right that I leave `public_url` alone at first in the Claude Gateway Terraform example?**

That's right. In the Cloud Run Terraform example in the anthropics/claude-code repository (`examples/gateway/gcp/terraform/`), `public_url` in `gateway.yaml` stays at its placeholder for the first apply. Afterwards you set it to one of two values: the `run.app` URL of the service, or your load balancer hostname. The `run.app` URL is the example's `service_url` output:

```bash
terraform output service_url
```

Once `public_url` holds the real value, re-apply. This differs from the `REPLACE_ME` markers in the same file, which must all be replaced up front because a Terraform precondition enforces that none remains.